**Q: Trying the context editing beta in Python with `claude-opus-5-6`. Is the beta called "context-editing" or something else, and how does the call look?**

The name differs from the feature's title: for context editing it is `context-management-2025-06-27`. With the Claude Python SDK, make the call through `client.beta.messages.create` and put that string in the `betas` list:

```python
client = Anthropic()

response = client.beta.messages.create(
    model="claude-opus-5-6",
    max_tokens=1024,
    messages=[{"role": "user", "content": "Hello, Claude"}],
    betas=["context-management-2025-06-27"],
)

print(response.content)
```

`client.beta` is the SDK namespace for calling the Claude API with beta features enabled, and the SDK turns the `betas` value into the `anthropic-beta` header. As with any beta, this feature is experimental: it may have breaking changes with notice, different rate limits or pricing, or limited regional availability.